**Design note: retiring a plugin from a pipeline-managed Slack setup**

Our pipeline sends version-controlled plugin lists to Claude Tag Bundles, which give Claude its tools in Slack. It uses the Python SDK and the Claude Tag API, a beta available to Claude Enterprise organizations. This note records how we retire a plugin.

**Changing installation settings is not enough.** Marking a plugin `not_available` or restricting it to a group of members may leave it loading from a Bundle, so retirement means removal from every place it was added.

**The stored list changes first.** We drop the ID from every list the pipeline sends before touching any Bundle, so the pipeline doesn't restore it. Then we list Bundles and run this for each `capp_` ID:

```python
import anthropic

client = anthropic.Anthropic()

def remove_plugin(bundle_id, target):
    current = client.beta.organization.claude_tag.bundles.plugins.retrieve(bundle_id)
    if target not in current.plugin_ids:
        return
    remaining = [p for p in current.plugin_ids if p != target]
    if not remaining:
        print("Last plugin, review manually:", bundle_id)
        return
    client.beta.organization.claude_tag.bundles.plugins.update(
        bundle_id, plugin_ids=remaining
    )
```

The function skips Bundles without the plugin and sends every other ID back. We flag the case where nothing remains, because an empty list removes all plugins and the rules for plugin updates define how to send one.

**Part of the work stays manual.** When the API refuses to change a Bundle, an admin removes the plugin in claude.ai. The admin also clears attachments there that the Bundle listing can miss, including all of Slack, a workspace, or a channel. Sessions already running might hold on to the plugin after these steps.